**Q: I got a 200 after registering my bucket as External Storage, so it's verified now, isn't it?**

Not yet. A successful call to the Claude API's beta Create External Storage endpoint saves the bucket as `pending_configuration`, and verification happens when the storage is activated. The 200 response has this shape:

```json
{
  "id": "estrg_01SDCCSbTxrXDpWc1phhtcfK",
  "created_at": "2024-10-30T23:58:27.427722Z",
  "display_name": "display_name",
  "provider_config": {
    "account_id": "111122223333",
    "bucket_name": "acme-safety-retention",
    "region": "us-east-1",
    "type": "aws"
  },
  "setup_template_version": "2",
  "status": {
    "type": "pending_configuration"
  },
  "type": "external_storage",
  "updated_at": "2024-10-30T23:58:27.427722Z",
  "user_profile_id": "uprof_01SDCCSbTxrXDpWc1phhtcfK"
}
```

The `id` starts with `estrg_`, except that through Claude Platform on AWS, storage with provider type `aws` uses its bucket ARN as the ID. `display_name`, `setup_template_version` and `user_profile_id` can each be null.